**What CI catches, and misses, about breaking changes in the Anthropic Python SDK**

A changed signature in a hand-written helper slips past CI in the anthropic-sdk-python repository, so its author has to mention it. CI does catch two other things, comparing against the `breaking-change-baseline` tag if it exists or else `main`, and skipping when there is neither. Public symbols that have disappeared are flagged by `scripts/detect-breaking-changes.py`. Whether older tests still type-check is answered by `scripts/detect-breaking-changes`, which restores the base's `tests/api_resources`, `tests/test_client.py` and `tests/test_response.py` and runs `./scripts/lint`.